# The session object returned by Archive Session

When a client archives a session through the Managed Agents beta of the Claude API (`POST /v1/sessions/{session_id}/archive`), the reply is a `BetaManagedAgentsSession`, the object that represents a Managed Agents session. Its `type` is `"session"`.

The top-level fields of the example response fall into a few groups. Identity and labeling come from `id` (prefixed `sesn_`), `type`, `title` and `metadata`. State and timing come from `status`, `created_at`, `updated_at` and `archived_at`. Other identifiers appear in `environment_id` (prefixed `env_`), `vault_ids` (each prefixed `vlt_`) and `deployment_id`. Measurements and results sit in `stats`, `usage` and `outcome_evaluations`. The remaining fields are `agent`, `resources`, `async_tools` and `budget`.

The `agent` field is a nested object with the agent's configuration. It has `id` (prefixed `agent_`), `name`, `description`, `type` and `version`, along with `system`, `tools`, `skills`, `mcp_servers`, `multiagent`, `execution_identity` and `model`. Inside `model` are four fields: `id`, such as `claude-opus-5-5`, then `effort`, `inference_geo` and `speed`.

The `resources` field is a list whose entries have IDs prefixed `sesrsc_`. Two kinds appear in the example. A `file` resource has a `file_id` and a `mount_path`, here `/uploads/receipt.pdf`. A `github_repository` resource has a `url`, a `mount_path` such as `/workspace/example-repo`, and a `checkout` object such as `{"name": "main", "type": "branch"}`.